**Q: Our Claude app's eval uses a second model as the grader. I'd leave its tokens out of the per-pass cost, since it isn't the product. Reasonable?**

No. In a model-graded eval the judge calls belong in the total, because the figure you're after is what one pass over the eval set costs at one rep. That per-pass cost feeds the budget for the whole hill-climb loop of edit-and-rerun rounds.

Get it from real data instead of guessing. Open a recent results file and add up the `usage` fields across every case, judge calls included. If no results file exists yet, do a small sample run and sum `usage` from that. The token totals are then multiplied by your provider's per-token prices.